Priya maintains an open-source mail server and wants to know which of its riskier code a stranger could reach before logging in. The Claude Security plugin for Claude Code, in the anthropics/claude-plugins-official repository, has a stage for this question. Its attack-surface-analysis skill runs as a pipeline, and stage 2 is the Early Reachability Audit, defined in `early-reachability-audit.md`. The rules in the skill's SKILL.md bind in this stage too.

The stage tells Claude to map sensitive and complex code paths that can be reached in any of three early ways: pre-authentication, 0-click (with no action by the victim), or before the protocol state transition that should gate them. It does this regardless of the configuration required, so a parser that Priya's server enables only through an optional setting is mapped along with the code that runs by default.